A beekeeping-supply shop's part-time programmer knows the OpenAI Python SDK well and has never called Claude. She wants the shortest script that proves a request gets through before she touches the shop's help widget.

The OpenAI SDK compatibility layer on the Claude API lets her keep the library she knows:

```python
import os

from openai import OpenAI

client = OpenAI(
    api_key=os.environ.get("ANTHROPIC_API_KEY"),
    base_url="https://api.anthropic.com/v1/",
)

response = client.chat.completions.create(
    model="claude-opus-5-6",
    messages=[
        {"role": "system", "content": "You are a helpful assistant."},
        {"role": "user", "content": "Who are you?"},
    ],
)

print(response.choices[0].message.content)
```

Three values make this a Claude call: a Developer API key read from `ANTHROPIC_API_KEY`, the `base_url` of the Claude API endpoint, and the model name `claude-opus-5-6`. The reply text is at `response.choices[0].message.content`. If her key is a personal or service account key scoped to the organization, each request also needs the `anthropic-workspace-id` header. This layer is intended mainly for testing and comparing models.